A runbook author at a crop-forecasting cooperative has one line under "if the backup test errors out": try again. The cooperative runs self-hosted Claude Managed Agents on both Kubernetes and Docker Compose, and that line hides a difference between them.

Fix the cause of the error first on either platform. On Kubernetes, the second database must then be removed by hand:

```sql
DROP DATABASE <database>_restored;
```

After that, a database administrator creates it again with `CREATE DATABASE <database>_restored OWNER <role>;`, and the `age` and `pg_restore` load is repeated.

Docker Compose needs no separate cleanup. Its combined create-and-load command starts with `DROP DATABASE IF EXISTS ${POSTGRES_DB}_restored`, so whatever the failed attempt left behind is cleared when the same command is run again. The runbook should therefore list three actions for Kubernetes (drop, create, load) and one for Docker Compose (rerun).